A pitchbook coordinator needs an overlong company profile shortened by tonight and proposes dropping the table that splits revenue by business unit, since it takes the most room.

Under the Investment Banking / M&A reference of S&P Global's tear-sheet skill, kept in the anthropics/financial-services repository on GitHub, that table stays. The tear sheet has a limit of two pages, but the reference names four parts that are never cut for length: Business Overview, Revenue & Segment Breakdown, the core Financial Summary, and the company's own transactions in M&A Activity.

Space comes from elsewhere, following the reference's cut order, which starts by omitting the Ownership Snapshot and then removes Comparable Sector Transactions. The protection is narrower than it may look: it covers the core of the Financial Summary but not its Capital Structure sub-table, and the company's own deals but not precedent deals.